Owen administers the Zoom account for a regional charity. A program director has asked whether Claude will be able to find past meetings by topic and draw on what was said in them, and Owen wants to know if an account setting affects that.

Two settings do. The zoom-mcp runbook in the partner-built Zoom plugin, from Anthropic's knowledge-work-plugins repository, says to confirm that **Smart Recording** and **Meeting Summary** are enabled if you expect semantic search, meeting assets or transcript-rich recording content to be useful. Both are features of Zoom's AI Companion.

To check, Owen signs in to the Zoom web portal and goes to **Admin → Account Management → Account Settings → AI Companion**. This is the fourth and last step in the runbook's preflight checklist for the Zoom MCP server, after the token, tool discovery and scope checks.